**Stopping Claude from saving interactive pages**

An organization that doesn't want Claude's interactive pages saved on people's computers can have an admin prevent Claude from creating them. The option arrived in the week of December 7–11, 2026, for Claude Desktop on third-party (3P), where Claude operates through a provider the organization has selected. Anthropic calls these saved pages live artifacts, and its changelog lists the control as "Turn off live artifacts."